**Claude saved my report to `/tmp` during code execution and I never received it. Do I have to regenerate the whole thing?**

You don't. The Claude code execution tool returns only files left at the top level of `$OUTPUT_DIR`, the output directory of each Bash call, but a file written elsewhere still exists in the container. To recover it, take the `id` from the `container` object in the earlier response, send it in the top-level `container` parameter of a new request, and ask Claude to copy the report into `$OUTPUT_DIR`. The result then carries a `file_id` that you download with the Files API. This depends on the container still being alive: a request that references an expired container returns an error.